Hana organizes training sessions for a logistics firm, and each Zoom session has a feedback questionnaire attached. She asks a colleague to automate three jobs: checking what a session's questionnaire contains, editing it, and removing it from sessions that no longer need one. Zoom calls these meeting surveys, and the granular scopes reference in the partner-built Zoom plugin of anthropics/knowledge-work-plugins gives one scope per job. Getting a meeting survey uses `meeting:read:survey`, updating one uses `meeting:update:survey`, and deleting one uses `meeting:delete:survey`. Each of the three also comes with an `:admin` or `:master` suffix, for example `meeting:update:survey:admin` or `meeting:delete:survey:master`. Since the action in the middle of the name changes with the job, a tool doing all three needs a read, an update and a delete scope.